The whole-application path for Enterprise Frontier Safeguards (EFS) on Claude Platform requires exactly one thing from your user profiles: one of them must be approved for your whole application. An existing approval carries forward. When a user profile already has it, keep using that profile, and don't switch merely because the setup process creates another user profile.